**Q: While migrating to the Claude Agent SDK, I noticed `package.json` still lists `@anthropic-ai/claude-code` at `"^0.0.42"`. I figure I just rename the key and leave the version alone, right?**

Renaming the key is only half of it. Replace `@anthropic-ai/claude-code`, the old Claude Code SDK package for TypeScript and JavaScript, with `@anthropic-ai/claude-agent-sdk`, and change the version range too. In your case, a range of `"^0.0.42"` would become, for example, `"^0.3.0"`. The dependency entry goes from the first line below to the second:

```text
"@anthropic-ai/claude-code": "^0.0.42"
"@anthropic-ai/claude-agent-sdk": "^0.3.0"
```

This edit is needed only when the old package still appears in `package.json`.